**Worked Example: From an Unmeasured Proposal to a Tested Claude API Saving**

Consider a team whose support assistant runs on the Claude API. They run `/claude-api cost-optimize`, and the profile shows that thinking and tool calls dominate spend. Lowering `effort` is a candidate, but the project has no eval, meaning no scored test set for output quality.

**Stage 1: the lever waits.** Lower `effort` is a tradeoff, since it exchanges cost for intelligence. With no eval to check it, the change is not applied. It appears in the report as a proposal, stating the savings expected and the published quality cost. The same treatment would apply to any change for which the team had declined to approve measurement runs.

**Stage 2: the prerequisite is named.** The team wants more coverage than the cost workflow's minimal eval recipe provides. The report's closing section therefore points to `/claude-api build-eval`, which produces a fuller eval.

**Stage 3: the team picks a route.** With the eval built, they can return to the cost workflow and measure its shortlist of ranked levers, one change at a time, keeping or reverting each. Alternatively they can run `/claude-api hillclimb` and give it the goal "Cut cost per request", in which case that command carries out a search of its own.

A teammate unfamiliar with the process asks to see it run in full. Anthropic's cookbook "Cost optimization on the Claude API", at `https://platform.claude.com/cookbook/cost-optimization-cost-optimization`, suits that request, being an end-to-end worked example that can be executed.